A team that wants to deploy agents at scale and trigger them from its own application needs a way to specify what each agent can do and where it runs. That means choosing tools, personas and capabilities for each agent, preparing sandboxes with suitable packages and network controls, and launching runs on demand. Anthropic's suite of APIs covering these tasks is called Claude Managed Agents.